**Q: After a failover to another Claude model I got `model_binding_mismatch`. Which part of my history did I corrupt?**

That report doesn't point to an edit. A replayed `thinking` block faces two tests on the Claude API. First comes the model check: can the model now reading the block read blocks from the model that produced it? `model_binding_mismatch` belongs to that test. Second comes the prefix check: is the conversation before the block unchanged? The `model` field isn't part of the compared prefix, so switching it never fails the prefix check by itself.

As of 2026-09-03, observed with `claude-opus-5`, `claude-opus-5-5`, `claude-fable-5` and `claude-fable-5-1`, a switch did not fail the request in either `prefix_mismatch_behavior` mode (`"error"` or `"drop_block"`). The model check has no error setting: an unreadable block is dropped.